The backup key is an `age` key pair that encrypts the database dump you take before upgrading self-hosted Claude Managed Agents. Encryption is needed because the dump contains the full session history in plain text. If you don't already have a backup key, generate one with `age` version 1.4.0 or later:

```bash
age-keygen -o cma-backup.agekey
age-keygen -y cma-backup.agekey > cma-backup.agepub
```

The first line writes the private key to `cma-backup.agekey`. The second writes the public key to `cma-backup.agepub`. These commands are the same for Kubernetes and Docker Compose deployments.